# Worked example: an organization owner visits her own account pages

Dana is an organization owner in Claude for Government. She wants to look at her own account details, usage limits, and active sessions. Those live in the Account portal, the personal area of the Claude for Government web portal.

**Signing in.** Because Dana is an organization owner, signing in to the web portal puts her in the organization admin area, not on her personal pages.

**Crossing to the personal side.** She scrolls to the page footer and selects **Switch to user view**. Owners can use this link at any time, and it brings up her own account pages.

**Looking around.** What Dana sees now concerns her alone. The Account portal is meant for viewing one's own details instead of managing other people, so nothing she does on these pages affects any other user in her organization.

**Leaving.** The footer, which appears at the bottom of every page in the Account portal, displays her email address and gives her two ways out:

| Footer control | Result | Who sees it |
|---|---|---|
| **Switch to admin view** | Returns to the administrative area | Organization owners and tenant administrators |
| **Sign out** | Ends the session currently in use | Every user |

Dana has more administrative work to do, so she picks **Switch to admin view**. Had she chosen **Sign out**, she might or might not have been asked for her credentials at the next sign-in, because that depends on how her agency has set up single sign-on.